Signing a Business Associate Agreement (BAA) with Anthropic makes the Enterprise Frontier Safeguards beta unavailable on two other platforms, while on Claude Platform on AWS the agreement alone is no barrier. This matters when planning a separate organization for protected health information, because the setting that organization needs, HIPAA readiness, depends on having the BAA. An organization with that setting enabled can't itself get Enterprise Frontier Safeguards.